**Q: I found a file called report-template.md in the S&P Global plugin. What is it for?**

It belongs to the earnings-preview-beta skill in the partner-built S&P Global plugin, which lives in Anthropic's GitHub repository anthropics/financial-services at `plugins/partner-built/spglobal/skills/earnings-preview-beta/report-template.md`. The file is the HTML template for an earnings preview report on a single company. It supplies the structure and styling, with placeholders such as `[COMPANY]`, `[TICKER]` and `[DATE]`. The data, charts and narrative are then customized from the research gathered in Phases 1-5 of the skill. S&P Global provides the plugin's skills as-is and says that generated outputs and data are not guaranteed to be correct, so a finished report should be verified.